Sometimes the paths of a Claude Tag Bundle credential can be seen in just one place, claude.ai. That is the case for a read-only credential. Reading it through the Claude Tag API (a beta for Claude Enterprise organizations only) won't show its paths, and neither will Activity Feed rule events such as `ccr_agent_proxy_rule_updated`, which leave path text out. Anyone checking the paths of a read-only credential needs to open claude.ai.